**Q: Six months from now, how will anyone scanning `git log` know which eval we added and how our Claude app scored back then?**

The commit message records both. When the `/claude-api build-eval` workflow commits an eval, its message names the flow and the baseline score. The flow is the name used for `<flow>` in the `.claude/hillclimb/<flow>/` directory, and the baseline score is the result of the full run against the model you care about. The same rule applies whether you commit the eval alone, which is the recommended option, or commit it along with its transcripts. Before committing, the workflow stages the files and writes the `.gitignore` lines. If you make the commit by hand, include those same two details in your message.